**Seeing Claude's last response while editing with Ctrl+G**

When you press Ctrl+G to edit in Claude Code, Claude's most recent response can appear as comments. The option is not stored in `~/.claude/settings.json`, `.claude/settings.json`, or `.claude/settings.local.json`; it is a global config key, and its place is `~/.claude.json`. The key to set in that file is `externalEditorContext`.